The lead developer of a home-brewing recipe advisor has an observability account ready and wants Claude's activity to appear in it. She holds the admin role in her Claude Console organization, which this job requires.

What she needs is an OpenTelemetry destination, the entry that tells the Claude API which OTLP endpoint gets the traces and how to authenticate with it. She opens https://platform.claude.com/settings/opentelemetry and clicks **Add destination**. She completes the form, where **Name** is an optional label such as "Acme's observability platform", and clicks **Add destination** a second time to save.

From that point, Anthropic sends traces of her organization's Claude Platform activity to the third-party provider's OTLP/HTTP endpoint, in accordance with her provider terms and access controls. Delivered data is held by that provider, outside Anthropic, under its retention and access controls.